**With a JSON body or without: how Claude Tag cURL headers differ**

Whether a cURL request to the beta Claude Tag API (Claude Enterprise only) sends a JSON body decides exactly one header. With such a body, the request has four headers:

```
x-api-key: <your key>
anthropic-version: 2026-10-21
anthropic-beta: experimental-claude-tag-2026-10-21
content-type: application/json
```

Without a JSON body, the last line drops out and the first three remain, since those go on all requests. For the key's value, Anthropic's sample code uses the environment variable `ANTHROPIC_API_KEY`.